**The Approve and post button in Claude Tag**

**Approve and post** is a button a Slack member can select on a message Claude drafted in a direct message. If the draft is for a public channel Claude wasn't a member of, approval has two effects: Claude posts the message in the channel the member named, and Claude joins that channel. Slack's audit log records the join as the Claude app's action with no inviter, since Claude uses its own `channels:join` permission and the member's selection isn't visible in the log.